Someone once added "message number 14" and today's date to the instructions of a running-coach chatbot on Claude Haiku 5.5. The app also converts every reply into its own message classes and back before resending. Conversations now fail or lose reasoning after a few turns.

Both habits break preserved thinking, under which the Claude API requires the `system` prompt, tools and messages before a `thinking` block to match what produced that block. They are tier 1, the accidental causes: a system prompt re-rendered with per-request content (a date, a counter, live state), and drift from a round trip through an SDK or the app's domain model.

The fix is to remove the edit, since nothing about the product needs it. The coach's system prompt stops being re-rendered per request, and earlier messages go back unaltered by the lossy conversion.